A single line of code written with Claude Code is enough for a pull request to be counted, provided the pull request was merged. The Claude Code analytics dashboard on Team and Enterprise plans reports these pull requests both as a number and as a proportion of every merged PR, on separate cards. The metric is labeled "PRs with Claude Code" and comes from the public beta contribution metrics that use GitHub integration.